**How to fetch a month's cost by project and cost code in Python**

This procedure uses the Usage and Cost Analytics API's beta reports by project and project tag (beta header `analytics-usage-cost-2026-08-24`), which are available to Claude Enterprise organizations. A project tag is a key and value label on a claude.ai project.

1. **Get a key.** Your organization's primary owner turns on the Analytics API and creates an Analytics API key with the `read:analytics` scope. A parent organization's key won't work for project tag reports. Put the key in the `ANTHROPIC_API_KEY` environment variable, where the sample reads it.
2. **Work out the tag key.** Open the tags page under **Organization settings** in claude.ai, take the tag's name, lowercase it, and turn each space into an underscore. **Cost code** becomes `cost_code`.
3. **Tag the projects.** Set the tag on each project in claude.ai or with the Admin API.
4. **Send the request** with the latest Python SDK:

```python
import anthropic

client = anthropic.Anthropic()

rows = client.beta.organization.analytics.cost.list(
    starting_at="2026-11-01T00:00:00Z",
    ending_at="2026-12-01T00:00:00Z",
    group_by=["claude_project_id", "tags.claude_project[cost_code]"],
    limit=1000,
)

for row in rows:
    tags = row.group.tags or {}
    cost_code = tags.get("claude_project", {}).get("cost_code")
    print(f"{row.group.claude_project_id}, {cost_code}: {row.cost.amount}")
```

Swap in your own tag key everywhere `cost_code` appears, but leave `claude_project` exactly as it is. To report on a different month, edit both dates.

You don't need paging logic in this loop, because the SDK requests all pages on your behalf, and so does the `ant` CLI. Only cURL users page by hand, repeating the request with `page` set to the last response's `next_page` until `has_more` comes back `false`.